An animation studio hasn't settled where its internal storyboard-notes assistant will run. The developer's onboarding runbook has one line, "get admin rights," for whoever files for Anthropic's approval, and IT has sent it back as too vague.

For Enterprise Frontier Safeguards (EFS, in beta), the applicant's role differs by platform, so the runbook needs three lines:

- **Claude Platform:** the Organization Admin role in the organization that applies.
- **Claude Platform on AWS:** the Admin role in the Claude Console, selected when signing in from the AWS Console.
- **Claude Models on Google Cloud (Anthropic managed):** `roles/claude.admin` on the Google Cloud project whose Claude organization applies. This role lets the applicant open the Console from Google Cloud.

On all three, the applicant also needs Organization Admin in each organization the company already linked in the Verification Portal.